A hotel group keeps each property in its own Zoom subaccount. The central telecom coordinator wants one app that shows the peered phone numbers for every property and changes them when a hotel opens or closes.

Zoom's classic OAuth scope `phone_peering:master` is the one written for subaccounts. The classic scopes reference in the Zoom plugin's oauth skill (`partner-built/zoom-plugin` in `anthropics/knowledge-work-plugins`) describes it as "View and manage subaccounts' E164 numbers sent via peering API." Five APIs are associated with it: List peering phone numbers, Add peering phone numbers, Remove peering phone numbers, Update peering phone numbers and List carrier peering phone numbers. The coordinator's app would request `phone_peering:master`, use the two list APIs for its overview, and use the add, update and remove APIs for openings and closures.